**Can one request both move a memory and rewrite its text? And do I address it by path?**

One request can do both, and you address the memory by ID. UpdateMemory in Claude Managed Agents (beta) targets an existing memory, a text document in a memory store, through its `mem_...` ID. It changes `content`, `path`, or the two together, and changing `path` is how a rename works:

```http
POST /v1/memory_stores/{memory_store_id}/memories/{memory_id}
anthropic-beta: agent-memory-2026-07-22

{"path": "<new path>", "content": "Revised deployment checklist"}
```

Send only `path` for a rename or only `content` for an edit. The 100KB limit per memory still applies. You can add an optional `precondition` with a content hash, and a mismatch returns `409` with `memory_precondition_failed_error`.